At a dog-training video service, one engineer designs the assistant and a web backend launches it for each customer. The team wants the backend able to start runs but unable to redefine the assistant.

Claude Managed Agents on Claude Platform on AWS separates these through IAM actions in the `aws-external-anthropic` namespace:

```text
POST /v1/agents                CreateAgent
POST /v1/agents/{id}           UpdateAgent
GET  /v1/agents/{id}/versions  GetAgent
POST /v1/sessions              CreateSession
POST /v1/sessions/{id}         UpdateSession
```

The engineer's role receives `CreateAgent` to define the agent, `UpdateAgent` to change it later, and `GetAgent` to read its versions. The backend's role receives `CreateSession` to start a session and `UpdateSession` to modify one afterward. Without `CreateAgent` or `UpdateAgent`, the backend cannot alter the agent definition. Both update routes use `POST` on the resource ID, yet they need `Update` actions, not `Create` actions.